A pull request bot built on Claude Code GitHub Actions used to inspect the repository without trouble. After an update, its maintainer, Julien, sees it held up on commands that only read, such as one that lists a path containing `$HOME`. Nothing in those commands writes or deletes, so he suspects a bug.

The behavior comes from a breaking change in Claude Code 2.1.347 (December 14, 2026) for Agent SDK apps and Claude Code GitHub Actions. Read-only Bash commands that contain shell syntax, such as `$` or brackets, now need the app's permission or a `Bash` allow rule, a permission rule that pre-approves commands.

Julien can add a `Bash` allow rule covering the commands that the bot relies on. A developer with an Agent SDK app can do the same, or have the app grant permission for those commands.